Flagging gaps in onboarding documents, after parsing them and running the rules engine, is the workflow covered by the single agent listed under "Operations & onboarding" in Anthropic's Claude for Financial Services. That agent is the KYC (know your customer) Screener, found in `anthropics/financial-services`. Approval of onboarding is outside what it does, since the README excludes that action for the repository's agents.